**Finding the jobs someone put on hold**

Over the holidays, a marketing agency stopped several of its recurring agent jobs. In January, Aisha, the agency's technical administrator, needs to know which ones are still on hold without reading through the whole list.

The `status` filter in the Claude API's Managed Agents beta answers that. On `GET /v1/deployments`, this optional query parameter accepts `active` or `paused`; when it is omitted, deployments in both states are returned.

```bash
curl "https://api.anthropic.com/v1/deployments?status=paused" \
    -H 'anthropic-version: 2026-10-21' \
    -H 'anthropic-beta: managed-agents-2026-04-01' \
    -H "Authorization: Bearer $ANTHROPIC_API_KEY"
```

The filter does not reach archived deployments. If Aisha wants those as well, she uses the `include_archived` parameter instead, in a request without `status`, because the two parameters cannot be combined.